A spreadsheet add-on writes formulas with the Claude API and charges one credit per request. To keep each credit profitable, the developer lowered `effort` and treated that as a limit, but token counts still vary from one request to the next.

The two available controls do different jobs. The `effort` parameter guides how deeply Claude thinks, yet it doesn't guarantee any token count. A hard ceiling comes from `max_tokens`, which caps a request's total output, meaning thinking and response text combined.

For the add-on, `effort` remains useful for steering thinking depth, while `max_tokens` is the setting that bounds the output of a single credit. The value has to be high enough to hold both the thinking and the formula with its explanation. A response that reaches the cap stops with `stop_reason: "max_tokens"`, which the add-on can check before inserting anything into a cell.